HIPAA eligibility does not extend to Claude Managed Agents, which is in beta on the Claude API and Claude Platform on AWS. The "Not eligible" status covers every Managed Agents sub-feature, so self-hosted workers are included. This differs from the zero data retention (ZDR) status, which is also "Not eligible" but makes an exception for self-hosted Managed Agents under Legacy ZDR. The HIPAA status lists no such exception.